Two things in Hamid's Claude Code setup refuse to load. He tucked a skill next to his plugin's manifest to keep things tidy, and he saved his MCP server definitions at `~/.claude/.mcp.json`.

Both files are in the wrong place for a Claude Code plugin. Only `plugin.json`, the manifest that names the plugin, goes inside the `.claude-plugin/` folder, and components saved there don't load. The plugin root, where components belong, is the plugin's own directory and not `~/.claude/` itself, so a `.mcp.json` saved at `~/.claude/.mcp.json` doesn't load either. Hamid moves each file under his plugin's directory, beside the `.claude-plugin/` folder:

```text
ops-kit/.claude-plugin/plugin.json
ops-kit/skills/deploy-check/SKILL.md
ops-kit/.mcp.json
```

He then starts a session with `claude --plugin-dir ./ops-kit`, passing the plugin root.